Two chores worry the developer of a crowdfunding-update agent on Claude Managed Agents: signing in to an MCP server the first time, and keeping the sign-in alive. He has a background job for the second and hopes the platform covers the first.

It is the other way round. The initial access and refresh tokens are his to obtain, in whatever way the MCP server documents. Renewal is handled by Anthropic once the `mcp_oauth` credential in his vault (the managed credential store) has a `refresh` block inside `auth`:

```json
"refresh": {
  "refresh_token": "<refresh token>",
  "client_id": "<your OAuth client_id>",
  "token_endpoint": "https://api.notion.com/v1/oauth/token",
  "token_endpoint_auth": { "type": "none" }
}
```

The block turns on auto-refresh: Anthropic posts the `refresh_token` grant to `token_endpoint`, shown here for Notion. `client_id` is his own OAuth client's, and `token_endpoint_auth` of `"none"` suits a public client with no secret.